An immigration clinic and a housing clinic need different intake templates and different document templates, so the `/client-intake` and `/draft` commands in Anthropic's legal-clinic plugin have to know what kind of work a clinic does. The professor supplies this by choosing among immigration, housing, family law, consumer protection, criminal defense, civil rights and other, and more than one choice is allowed. That practice-area question comes in Part 1 of `/legal-clinic:cold-start-interview`, the one-time setup skill in the anthropics/claude-for-legal repository.